**Q: Do I need a separate `LICENSE` file for my Claude plugin, or is the manifest field enough?**

Either one is enough. Anthropic's plugin directory requires a `LICENSE` file in the plugin folder or a `license` field in the manifest, `.claude-plugin/plugin.json`. Validation blocks a plugin that has neither.

A manifest containing this line meets the requirement:

```json
"license": "MIT"
```

Should you remove that field later, add a `LICENSE` file to the plugin folder in its place. The license check is one of the directory's own checks, so it runs when you use **Validate** in the developer portal. Claude Code's `claude plugin validate` command checks for syntax and schema errors and doesn't include it.